# Worked example: from pushed branch to draft PR in a Claude Code cloud session

Priya starts a cloud session at claude.ai/code and asks Claude to fix the failing auth test in `tests/test_auth.py`. She steps away while Claude works on cloud infrastructure, and when she returns, Claude has pushed its branch to GitHub.

Beside the chat, the **Changes** card reads `+42 -18`, meaning 42 lines added and 18 removed over the course of the session. She clicks the numbers and the diff view opens.

One line uses a variable name she dislikes. Hovering over it reveals a **+** by the line number, so she clicks it, types "rename this to match the fixture", and presses Enter. She adds a second comment further down. To hand both to Claude she sends a chat message, "Please address my comments", because comments are delivered with the next message. Claude sees where in the diff each comment was left.

Priya wants teammates to look before the work is marked ready, so she needs a draft. A plain click on **Create PR** would create a regular pull request with a generated title and description. Instead she right-clicks **Create PR**, picks **Create draft PR**, which changes the button's action, and then clicks the button.

An hour later CI fails. Creating the pull request did not end the session, so she pastes the failure output into the same chat and asks Claude to fix it. She handles a reviewer's comments the same way. For her next task she plans to use Auto-fix pull requests, which has Claude monitor the PR automatically.